Dalia manages IT for an architecture firm. She is testing a service that transcribes design reviews on Zoom, and she wonders whether she must write code just to switch the streaming on, or whether it can be turned on by hand during a meeting.

Either route works, according to the RTMS bot guide in the partner-built Zoom plugin in Anthropic's anthropics/knowledge-work-plugins repository. RTMS (Real-Time Media Streams) lets a bot subscribe to a meeting's media over WebSockets, and the first step of the flow is triggering it. One way is a REST API call:

```
POST /meetings/{meetingId}/rtms
```

The other way is to start RTMS manually from the Zoom client. Because the manual start exists, the API trigger is optional. Dalia can begin her tests from the client and add the call later. After either trigger, the bot waits for the `meeting.rtms_started` webhook.